Deriving a local filename from a download's address, or passing that address on to Claude, calls for cleaning it first. The remote server controls the value, and once redirects finish its query string often holds signed credentials. An executor for the Claude API's browser use tool (`browser_toolset_20260801`) should strip unwanted query parameters and sanitize what remains ahead of either use. The value in question is the `url` field of download entries in `browser_state.state_changes`.